A hobbyist programmer runs a sample notebook on her laptop and gets an error partway through. Her first draft of the complaint reads only "it doesn't work," and she suspects the maintainers will need more than that.

The Issue & Contribution Guidelines for Claude Cookbooks (anthropics/claude-cookbooks on GitHub) spell out what a good bug report includes. It names the specific file or notebook affected. It lists the steps to reproduce the issue. It compares expected and actual behavior, meaning what should have happened against what did happen. It describes the reporter's environment, specifically the Python version and the operating system. So her revised report names the notebook, walks through the cells she ran, states the output she expected and the error she saw, and gives her Python version and OS.